**Searching first: what the app sends to Claude**

Searching first means that an app runs its own search before calling the Claude API. The app then sends a single user message that contains the user's question and one `search_result` block for each document the search found. A `search_result` block holds a retrieved document's text along with its title and source. If a store's search for "How do I return an order?" finds an article on returns and another on refunds, that one message carries the question and two search result blocks, and Claude answers from them.